With tests under way and no other work left, `claude-opus-5-6` in this Messages API example tells the user "The tests are running." and then adds one more block to the same assistant message:

```json
{ "type": "tool_use", "id": "toolu_02", "name": "wait", "input": {} }
```

Nothing special marks it: the block has the usual `tool_use` shape, an ID separate from that of the slow call, and here an empty input object. This is a call to the wait tool, which requests declare for async tools on Claude Opus 4.8 and newer models. The SDK's tool runner can't handle it and answers with an unknown-tool error.